Usage tiers are the levels into which Claude API limits are organized. Every tier carries two sets of values: spend limits, which state the maximum monthly cost for API usage, and rate limits, which state the maximum requests per minute (RPM) and tokens per minute (TPM). Each tier has its own spend limits and rate limits.